**Could someone lay out the whole tool use flow from start to finish?**

I keep finding snippets for individual pieces and can't see how they connect.

Tool use with the Claude API has five steps:

1. The user asks a question that requires tool use.
2. Claude responds with a tool use block, its request to call a tool.
3. You execute the requested tool function in your own code.
4. You send a follow-up request with the tool result.
5. Claude provides a final answer using the tool output.

With a time question, the user asks what time it is, Claude requests your time function, your server runs it, and your server returns a value such as "12:47:13". Claude then answers with that value. Steps 3 and 4 are the developer's responsibility.